**Missing custom tool spans in a Claude Managed Agents trace**

*We set up OpenTelemetry API tracing for our Managed Agents sessions. Turns and model requests arrive nicely, but I can't find anything for the custom tools we wrote, and there are no client spans either. Which piece did we miss?*

You need SDK tracing as well. The `anthropic.custom_tool_use` span, which records a run of your own tool, is emitted by the Anthropic SDK inside your application. The SDK also emits the client span for each request, such as the CLIENT `anthropic.sessions.events.send` span. You get these only after setting up SDK tracing. API tracing and SDK tracing can each be set up alone, and with both in place a request's SDK spans and API spans appear in one trace.